**Claude Tag API availability**

The Claude Tag API changes and audits the settings of Claude Tag, which is Claude working as a teammate in Slack, for channels and workspaces. It also controls what Claude can access there. Access is limited to Claude Enterprise organizations, and no other kind of organization can use it. The API is in beta, and every request carries the beta header value `experimental-claude-tag-2026-10-21`.